**Pinning a Claude Code marketplace plugin that comes from git**

Marketplace owners can pin a plugin that Claude Code fetches from git. A Claude Code plugin marketplace lists its plugins in `.claude-plugin/marketplace.json`, where every entry says where its plugin comes from through a field named `source`. For entries whose source is based on git, the pin takes one of two forms, a `ref` or a `sha`.